# URL policies in the Python SDK's browser toolset

The Anthropic Python SDK's browser toolset, `browser_toolset_20260801`, is a single `tools[]` entry that declares member tools such as `navigate`, `screenshot` and `left_click`. It is used through `client.beta.messages`. The SDK ships no browser driver and no URL policy, so you write both: a driver that subclasses `BetaAbstractBrowserToolset20260801`, and a function that checks addresses.

That function has the shape `url_policy(context, url)`. Returning `None` lets the `navigate` call proceed, and raising `ToolError`, imported from `anthropic.tools`, refuses it. Three navigation actions never reach the policy: `back`, `forward` and `reload`.

The second argument is raw input. It is the string exactly as the model wrote it, so the SDK has not trimmed it, has not normalized it and has not added a scheme.

A convenient pattern is a factory that takes the allowed hosts and returns a `BetaURLPolicy`:

```py
import re
from urllib.parse import urlsplit
from anthropic.tools import ToolError
from anthropic.tools.browser import BetaURLContext, BetaURLPolicy

def example_policy(allowed_hosts: list[str]) -> BetaURLPolicy:
    hosts = [host for host in (entry.strip().lower().rstrip(".") for entry in allowed_hosts) if host]

    def policy(_context: BetaURLContext, url: str) -> None:
        if re.search(r"[\s\x00-\x1f\x7f]", url):
            raise ToolError("blocked: the address contains whitespace or a control character")
        with_scheme = url if re.match(r"[a-z][a-z0-9+.-]*:", url, re.I) else f"https://{url}"
        parts = urlsplit(with_scheme.replace("\\", "/"))
        host = (parts.hostname or "").lower()
        if parts.scheme not in ("http", "https") or not any(host == h or host.endswith("." + h) for h in hosts):
            raise ToolError(f"blocked: {url} is not on an allowed host")

    return policy
```

The inner function allows only `http` and `https` pages whose host equals an allowed host or is a subdomain of one. Anthropic presents this code as an example and not as a production policy. A production version has to parse addresses the way a browser reads them and account for the many spellings of one host or IP address.